**Customers with half-updated clients still need to check and stop their jobs**

Devon runs a payroll-export server built on the Model Context Protocol (MCP). Several customers now connect on protocol version `2026-06-30`, but their clients declare only the older `tasks.*` capability. He wonders whether to give them new-style asynchronous results anyway.

He must not. Under SEP-2663 (created 2026-04-27, Final), the legacy capability is not part of the Tasks extension, `io.modelcontextprotocol/tasks`. On `2026-06-30`, servers MUST treat a client that declares only `tasks.*` as non-declaring with respect to the extension.

One allowance applies. If Devon's server supports the `2025-11-25` Tasks specification alongside the extension, it SHOULD continue to permit `tasks/get` and `tasks/cancel` from such clients on tasks created under that legacy flow. Those customers can then still read the status of their legacy exports and request cancellation.